**Briefing: HIPAA coverage for Claude Code and Claude Cowork running locally**

Anthropic announced in the Claude changelog that Claude Code and Claude Cowork can now fall under its business associate agreement (BAA) when they run locally. "Locally" means on a member's own computer. The change applies to HIPAA-ready Claude Enterprise plans.

**What changed.** On those plans, the two locally running tools can be covered under the BAA without zero data retention. An organization therefore does not need zero data retention in place for local Claude Code and local Cowork to come under the agreement.

**Which models.** Members working under this coverage can use what Anthropic calls Covered Models under the BAA. Claude Fable 5 is the example Anthropic names.

**Who can get it.** Coverage is offered on request, to organizations that have an Anthropic account team. Holding a HIPAA-ready Enterprise plan is the starting condition, and the request is a further step.

**How it is obtained.** Two parties act in order. First, the organization asks its Anthropic account team to make the HIPAA configuration available; this is the configuration that brings the local tools under the BAA. Second, once the configuration is available, the organization's Primary Owner applies it. The account team's part is making the configuration available, and the Primary Owner's part is putting it into effect.